`async with` and `async for` are the two constructs that the Anthropic Python SDK uses for asynchronous streaming from the Claude API. The first opens the stream by calling `messages.stream()` on an async client, named `async_client` below, with `model`, `max_tokens` and `messages`. The second iterates `stream.text_stream` and receives the reply's text as it arrives.

```python
async with async_client.messages.stream(
    model="claude-opus-5-6",
    max_tokens=64000,
    messages=[{"role": "user", "content": "Write a story"}]
) as stream:
    async for text in stream.text_stream:
        print(text, end="", flush=True)
```